**Fulfil and its connector for Claude**

Fulfil is an ERP (enterprise resource planning system) for growing e-commerce brands. The Claude marketplace on claude.com lists a Fulfil connector, which lets a user ask questions and get work done in Fulfil through Claude. The areas it names are orders, inventory, fulfillment, EDI (electronic data interchange) and accounting.

In its listing, Fulfil describes itself as a single system for several kinds of activity. Orders from Shopify, marketplaces, wholesale and retail run in it, together with inventory across warehouses, fulfillment, EDI, purchasing and accounting. The consequence, in the listing's words, is that "the operational record and the financial record are the same record."

Those records are what Claude works from when it answers a question through the connector. Three of the listing's examples concern day-to-day operations. For inventory, a user can ask about a SKU, the identifier of a stocked item: "How many units of SKU-1042 are on hand in each warehouse, and how many are already allocated?" For orders, the example is a diagnosis: "Why hasn't order SO-8891 shipped?" For purchasing, the question is "Which purchase orders are past their expected delivery date?"

The connection is made per merchant. Every merchant that uses the connector connects to their own Fulfil subdomain.